In the draft step of the math-proof `siege` skill, the judge sub-agent writes `DIR/proof.md` regardless of whether it also writes extra queries (`DIR/extra_q{k}.md` files). If it does write any, they are answered and the judge is invoked once more. The step also requires the judge to rewrite its running notes in `DIR/notes.md` and to reply in under 150 words.